A support engineer investigating why a Claude API request got no answer wants both a label and an account of the decline. For safety refusals the response supplies them as structured fields named `category` and `explanation`. They live in `stop_details`, which comes with responses whose `stop_reason` is `"refusal"`. In TypeScript, guard the access with both conditions:

```typescript
if (response.stop_reason === "refusal" && response.stop_details) {
  const { category, explanation } = response.stop_details;
  console.log(category, explanation);
}
```